A pod on Azure Kubernetes Service (AKS) starts out holding a token signed by its own cluster's OIDC issuer, and nothing from Microsoft Entra. If the issuer you registered with Anthropic is your Entra tenant, the pod has to convert that projected token into an Entra-issued one before it can authenticate to the Claude API, which makes two hops in total. The conversion depends on the pod's Kubernetes service account being federated with a user-assigned managed identity. The feature that provides this federation is Entra Workload Identity, used with Anthropic's Workload Identity Federation (WIF).